**Q: I assumed the assistant could just use Discord's search to dig up old conversations through the Claude Code Discord plugin. Can it?**

It can't, because Discord's search API isn't exposed to bots. The only lookback the plugin offers is its `fetch_messages` tool, which pulls recent history from a channel. Results come oldest-first, and each call is capped at 100 messages.

Every line in the output includes the message ID, so the model can pass it as `reply_to` in the plugin's `reply` tool to answer that message with native threading. Messages that carry attachments are marked `+Natt`.